# Test Plan: Speed Behavior of Claude API Server-Side Fallback

**Scope.** These cases verify an integration that sends fast mode requests (`speed: "fast"`) and lets the Claude API try named fallback models after a refusal. Each fallback model is an entry that may carry its own `speed`.

**Setup.** List the models by name. With `fallbacks: "default"`, entries cannot set `speed`, so cases 3 to 5 could not be built. Use non-streaming calls and assert on `usage.speed`. A stream keeps the first event's value in that field, and nothing reports the speed of a fallback model that steps in later.

| # | Entry `speed` | Condition on the fallback model | Expected result |
| --- | --- | --- | --- |
| 1 | Not set | You have fast mode, and its rate limit has room | Runs and bills at fast speed |
| 2 | Not set | No fast mode, or its fast mode rate limit is reached | Runs at standard speed |
| 3 | `"standard"` | Fast mode available | Standard, since the entry overrides the request |
| 4 | `"fast"` | The model has no fast mode | The whole request returns a 400 error |
| 5 | `"fast"` | Your fast mode limit is 0 or reached | The previous refusal comes back |

**Control case.** Repeat case 1 without `speed: "fast"` on the request. The attempt should run at standard speed.

**Quota for the run.** Budget extra headroom. Whenever an attempt is refused at fast speed and runs at standard speed, that model's requests-per-minute limit is charged two requests.